Python developers building a remote MCP server over HTTP follow four steps in Anthropic's mcp-server-dev plugin. They install the package with `pip install fastmcp`, then import the class using `from fastmcp import FastMCP` and instantiate it as `mcp = FastMCP(name=..., instructions=...)`. Each tool gets a decorator such as `@mcp.tool(annotations={"readOnlyHint": True})`, and the server is launched with `mcp.run(transport="http", host="0.0.0.0", port=3000)`. The framework in the `build-mcp-server` skill's `server.py` scaffold is FastMCP 3.x.